At a university, the shared AI gateway's model list answers correctly, but the team that owns it can't add Claude models to that list. Admissions staff, already signed in, see their email drafting requests fail.

For Claude for Outlook on an LLM gateway with `gateway_api_format: anthropic`, there is a way around this. When `GET /v1/models` succeeds but can't include any Claude models, the IT team serves Claude Opus 4.7 under this exact ID, if it can:

```
claude-opus-4-7
```

With no accepted ID to offer, Outlook usually sends messages to that one. For users who are already signed in, messages then usually work without the model menu and without a log-out.

Later arrivals need one extra step. Anyone who signs in afterward has to type `claude-opus-4-7` on the "Enter model name" screen, so the IT team hands that ID out.